Ingrid mirrors her agent's transcripts to an external backend and watches them from an operations dashboard. During long turns the dashboard lags, and then many entries appear at once.

That pattern matches the default of `session_store_flush`, a `ClaudeAgentOptions` field in the Python Agent SDK. It sets when mirrored transcript entries are flushed to `session_store`, the option that copies session transcripts to an external backend. The default value, `"batched"`, flushes once per turn or when the buffer fills. The other value, `"eager"`, triggers a background flush after every frame.

```python
options = ClaudeAgentOptions(
    session_store=store,  # her SessionStore
    session_store_flush="eager",
)
```

Ingrid chooses `"eager"` so that entries are flushed more often. The setting is ignored when `session_store` is `None`, so she has to pass both options.